Devon maintains an open-source library and travels often. He wants Claude to review his repository every few hours, but his laptop spends most of its time closed in a bag.

A Claude Code cloud scheduled task fits this. It runs in the cloud, Anthropic-managed by default, so it needs neither Devon's machine on nor an open session, and it persists across restarts.

Devon should plan around a few conditions. The task has no access to local files because it works from a fresh clone, so anything that exists only on his laptop is out of reach. The minimum interval is 1 hour, which rules out a check every few minutes. MCP servers come from connectors configured per task, and permission prompts are handled by Auto mode by default.